**An activity with a very long type name, `platform_user_profile_google_managed_data_controls_updated`, showed up in our Compliance API export. What is it telling me?**

It means that the Google-managed data controls of a user profile were updated. `GET /v1/compliance/activities` returns it with a `user_profile_id` string, the tagged ID of the profile whose controls changed.

The activity can also carry `updates`, an array of objects. That field is optional, so write your handling code to cope with its absence. As with neighboring activity types, there is an `actor`, and the `id`, `created_at`, `organization_id` and `organization_uuid` fields are optional. Deleting a profile is a different event, `platform_user_profile_deleted`, which uses the same `user_profile_id` field name.